**Q: My product has a content-writing feature and a live chat widget. Neither seems to need a top-tier model. Sonnet or Haiku?**

Possibly one of each. Content creation is an example use case for Claude Sonnet 5.6, and real-time applications are an example use case for Claude Haiku 5.5.

Claude Sonnet 5.6 is the suggested start when well-scoped work needs both speed and capability. Its other examples are bug fixes, targeted code generation, data analysis, visual understanding, and agentic tool use.

Claude Haiku 5.5 is the suggested start for the lowest latency and price. Beyond real-time apps, its examples are high-volume intelligent processing, subagent tasks, and cost-sensitive deployments that need strong reasoning.

Test each feature with your actual prompts and data before committing.